A slider in a patent-search tool lets analysts move the spending ceiling of a running job. One analyst drags it down to $3 on a job that has already used $3.40, and the developer must decide what the slider may allow.

The ceiling is the `budget` cap of a Claude Managed Agents session (beta, `anthropic-beta: managed-agents-2026-04-01`), changed with UpdateSession, `POST /v1/sessions/{session_id}`. Raising and lowering are both permitted, but the new value must exceed the list cost that the session has consumed. At $3.40 consumed, neither $3 nor exactly $3.40 is allowed, while $4 is.

Units matter when converting the slider position: the amount is in cents, so "500" means $5 and the $4 choice is "400". The slider applies only to sessions that have a budget, because one can never be added after creation.